Agent Skills, the folders of instructions, scripts and resources that extend Claude through the API, fit both organizational and personal work. Organizations use Skills to apply brand formatting to documents, to structure notes and reports around company templates, and to run analytical procedures specific to the company. Individuals use them for custom document templates, specialized data pipelines, and conventions for code generation or deployment.